**User navigated away: how do I give up on a pending Claude call?**

*It isn't a stream, only a plain `client.messages().create(params)` that hasn't come back yet. I figured cancellation in the Anthropic Rust SDK was a streaming-only thing.*

It covers every request. In this SDK, which is in beta, you cancel a request that hasn't finished by dropping it. That rule is the same for a stream from `create_stream()` and for any other call, including your non-streamed `create()`. When the user leaves, drop the pending request and it's canceled.

For a stream, that can be as short as:

```rust
let stream = client.messages().create_stream(params).accumulate().await?;
drop(stream); // cancels the unfinished stream
```